**I thought Grafana shipped as the default monitoring connector in the Engineering plugin from Anthropic's knowledge-work-plugins repository. Did I get that wrong?**

You did. The included MCP server for the Monitoring category is Datadog. Grafana is on the list, but as one of three other options, together with New Relic and Splunk. The Engineering plugin's files refer to this category with the placeholder `~~monitoring`, which stands for whatever monitoring tool the user connects. A team that runs Grafana can still use the plugin, since CONNECTORS.md says any MCP server in a category works, but Datadog is the only monitoring server listed as included.